Wanting replies to arrive as they are generated, a developer of a newsroom fact-checking agent edits the proxy address by hand so that it ends in `:streamRawPredict`. On a self-hosted Claude Managed Agents server with `inference.provider: gateway`, that edit is wrong, because the server derives the streaming address itself.

Turn on `inference.gateway.streaming` and leave `:rawPredict` in `inference.gateway.url`. With the `vertex-raw-predict` format, the streamed call goes to the same URL with `:streamRawPredict` substituted for `:rawPredict`.

```yaml
inference:
  provider: gateway
  gateway:
    format: vertex-raw-predict
    url: "https://proxy.example.com/{model}:rawPredict"
    streaming: true
```

The `bedrock-invoke` format works by a different rule: the streamed call goes to the configured URL with `-with-response-stream` appended. Both formats default to streaming off, and once it is on, the derived URL is the one where your proxy receives the streamed calls.